**If our EFS encryption key is disabled, do we get the same 24-hour grace as with the bucket?**

No, the key has a much shorter window and a wider effect. With Enterprise Frontier Safeguards (EFS, beta) on Claude Models on Google Cloud (Google managed), you can optionally supply your own encryption key for the encrypted records. If that key becomes unavailable, the end customers who use it can have their requests refused within about an hour.

Those refusals can hit requests to any Claude model, and they last until the key works again. An unavailable bucket differs on both points: it has a grace period of up to 24 hours, and the refusals apply to the models that EFS covers.